**Q: When I talk to Claude in the Office add-in instead of typing, where does my voice go? And why doesn't my friend, whose company uses Bedrock, have this?**

The feature is dictation, and Claude's Office add-ins offer it only when users sign in with a Claude account and inference goes to `api.anthropic.com`. An Amazon Bedrock deployment does not meet those conditions, which explains why your friend lacks it.

When you dictate, the add-in sends your Claude access token and streams your audio over a WebSocket connection to `pivot.claude.ai`. That host forwards both to Anthropic's transcription service and returns the transcribed text. Dictation is therefore an exception to the general rule that `pivot.claude.ai` serves only the interface, feature configuration, and operational telemetry.